`StructuredMessage<T>` is the response type for structured outputs in the Claude Java SDK, returned when a class `T` defines the JSON schema of Claude's answer. The parsed object is reached through its content blocks: stream `content()`, flatten to the text blocks, take the first, and call `text()` on it. That last `text()` returns the typed instance, here a `ContactInfo`, the class passed to `outputConfig()`.

```java
StructuredMessage<ContactInfo> response = client.messages().create(params);
ContactInfo contact = response.content().stream()
    .flatMap(block -> block.text().stream())
    .findFirst().orElseThrow().text();
```